When no vault credential matches a Model Context Protocol (MCP) server's URL, Claude Managed Agents (beta) attempts the connection unauthenticated, and a server that requires authentication makes that attempt fail. A failed OAuth token refresh is reported the same way, and so is a server's rejection of a credential taken from the session's vault, its attached collection of credentials. The `session.error` event labels all three cases `mcp_authentication_failed_error`.